**Do mid-conversation system messages work everywhere, and how is the data handled?**

*Quick overview, please. Is the `role: "system"` message feature in the Claude Messages API on every model, and what's its data-handling status?*

Mid-conversation system messages run on select models only, and the list varies by platform. If your model lacks support, migrate to a supported one or use the top-level `system` field. The feature is eligible for zero data retention, with restrictions applying to Covered Models, and it is eligible for HIPAA readiness. It is a request-shape capability of the Messages API: the messages pass through the standard inference path, and nothing is stored server-side after the response. The applicable endpoint is `/v1/messages` with `role: "system"` messages.